A developer who wants a web application to run inside the Zoom client's embedded browser needs to build two things. One is a server that takes care of OAuth, calls to the REST API and business logic. The other is the web app loaded inside Zoom, written in HTML/CSS/JS and using `@zoom/appssdk`. These are the backend and the frontend, and the combination is called a Zoom App. The partner-built Zoom plugin for Claude, found in Anthropic's knowledge-work-plugins repository on GitHub, describes this two-part design in its Zoom Apps architecture reference.